Out-of-date instructions carry a cost when an agent reads them in full each time it starts work: they consume context for no benefit. Claude Code handles a team's context file this way, with Claude reading all of it as a session begins. For that reason the recommended size limit is less than a page for CLAUDE.md.